**Validating resource server metadata in MCP discovery**

Resource server metadata, also called protected resource metadata, is the document in which an MCP server lists its authorization servers. In the example flow of the Model Context Protocol (MCP) specification 2026-07-28, the client does two things with it before it contacts the authorization server. It validates the metadata, and it builds the authorization server metadata URL. Both tasks follow whichever way the document was obtained, whether through a `resource_metadata` header value or through a `/.well-known/oauth-protected-resource` URI.